**What does `served_version_pinned: true` mean on a Claude Enterprise plugin?**

The plugin is pinned to a version, and members are served the one in `served_version_id`, which can be older than the newest stored one. Take this part of a plugin object from a Plugins API list response:

```json
{
  "name": "sales-toolkit",
  "served_version_id": "pluginver_01Km7tL4pR9xF5sU2zV3jP6q",
  "served_version_pinned": true,
  "latest_version_id": "pluginver_01Jd5sK2nQ8wE4rT6yU1iO3p"
}
```

Here the two IDs differ, so `sales-toolkit` is pinned to an earlier version. A newer version, the one in `latest_version_id`, is stored but not served. Choosing the served version, whether to roll back or to promote, is done with `POST /v1/organizations/plugins/{plugin_id}` and needs an Enterprise Admin API key with the `write:plugins` scope.